A web developer sees dashed lines that appear to travel across a transaction picture and wants to know how the motion is made and why the fee line moves differently. The tres-tx-story skill in the TRES Finance plugin for Claude Code specifies two CSS keyframes for its widget:

```css
@keyframes flowDash { to { stroke-dashoffset: -40; } }
@keyframes fadeUp   { from { opacity:0; transform:translateY(14px); } to { opacity:1; transform:translateY(0); } }
```

`flowDash` drives the arrows. Outflow and inflow arrows use `stroke-dasharray:8 5` with `animation: flowDash 1.1s linear infinite`, while the gas arrow uses `stroke-dasharray:4 4` with `flowDash 1.7s linear infinite`, giving it shorter dashes and a longer cycle. Cards and sections start at `opacity:0` and appear with `animation: fadeUp .5s ease forwards`, using staggered delays.